# Acceptance Tests for a Client That Handles Managed Agents Budget Pauses

Use these cases to verify an integration with Claude Managed Agents sessions that have a budget, a cap on consumed list cost at which the session pauses.

**1. Event order.** Feed the client `session.thread_status_idle` with `budget_reached` for two threads, then `session.usage`, then `session.status_idle` with `budget_reached`. This is the order the stream uses. Expected: the client marks the session as paused on the final event.

**2. A thread that finishes while crossing the cap.** Repeat the first case, but give one thread `stop_reason: end_turn`. This occurs when a thread's last request both exceeds the cap and completes its turn. Expected: the client still detects the pause, because it reads the session-level `stop_reason`.

**3. Input during the pause.** Have a user type a chat message. Expected: the client does not send it, since `user.message` returns a 400 at the cap. The session accepts only the settle events `user.tool_confirmation`, `user.tool_result`, `user.custom_tool_result` and `user.interrupt`.

**4. An open dynamic workflow run.** Deliver `workflow_run.status_idle` for a run that the budget paused, then press the stop button. Expected: the run is displayed as paused and not as ended, because an interrupt at the cap ends no run. After the budget changes, `workflow_run.status_running` returns it to active.

**5. Validation of a new cap.** Enter several amounts. Expected: the form compares each with the consumed list cost and allows those above it, whether they are higher or lower than the old cap.

**6. Removing the cap.** Choose the unlimited option. Expected: the session update contains `"budget": null`.